**Permission rules in Claude Code managed settings**

Permission rules control what Claude Code is allowed to do. For an organization's deployment, administrators set them in managed settings as part of configuring security policies. They address a different question from the `allowedProviders` key, which limits the API providers a managed machine may use. Defining what Claude Code can and cannot do in your environment is one of the steps that follow choosing a deployment option.